**`echo`: how the sample route becomes a tunnel URL**

`echo` is the route key used for the sample server in Anthropic's MCP tunnel Helm chart (Claude Platform, research preview), configured as `echo: http://hello-mcp:9000`. It produces the address `https://echo.<your-tunnel-domain>/mcp`. The general pattern is `https://<route>.<your-tunnel-domain>/<path>`: `<route>` is any key under `gateway.config.routes`, and `<path>` is wherever the upstream MCP server serves. Placing such a URL in a Messages API request or a Managed Agent session verifies the deployment end to end from Anthropic's side.